# How to set up the Law Student Plugin and start a study plan

These steps apply to the Law Student Plugin in Anthropic's claude-for-legal repository, where each skill is called in the form `/law-student:<skill-name>`.

**1. Gather your materials.** Collect past outlines, graded essays, old exams, syllabi, papers and MBE sets (practice questions for the Multistate Bar Examination). Old exams from the same professor are especially wanted. Aim for ten to twenty items. With fewer than that, the practice profile is flagged `LIMITED DATA`, and the skills that depend on it stay thinner until you add more.

**2. Run the cold-start interview.** This is the plugin's first run, and it is about you as a student, not about an organization.

```
/law-student:cold-start-interview
```

It combines an interview with a materials intake. Expect to cover your classes, your bar jurisdiction, your materials and your learning style, which is either drill-me or explain-to-me.

**3. Build a long-term plan.**

```
/law-student:study-plan
```

The plan is divided into phases, arranges subjects by weakness and includes an adaptive daily schedule drawn from your session history. The same command updates a plan that already exists.

**4. Feed the plan with sessions.** The command takes the form `/law-student:session <subject> <n>`, where `<n>` is the number of questions. For ten questions on contracts:

```
/law-student:session contracts 10
```

When the focused session ends, its results are used to update the plan.

**5. Look ahead to the exam.** Run `/law-student:exam-forecast [class]` for one of your classes. The skill analyzes earlier exams written by the same professor and forecasts the one coming up.